# Comparing `id`, `name`, `description` and `metadata` on a Memory Store

Every object in the `items` list of the Anthropic Terraform provider's `anthropic_beta_memory_stores` data source has four fields that identify or describe a memory store. All are read-only in the data source, and each has a different job.

| Field | Type | Limit or form | Purpose |
|---|---|---|---|
| `id` | String | `memstore_...` | Unique ID, used to attach the store to a session |
| `name` | String | 1–255 characters | Human-readable name |
| `description` | String | Up to 1,024 characters | Free text about what the store contains |
| `metadata` | Map of String | At most 16 pairs | Key-value pairs for the user's own use |

The `name` has a second role beyond being readable: the slug of the store's mount path under `/mnt/memory/` is derived from it.

The `description` and `metadata` fields differ most in audience. A description is included in the agent's system prompt when the store is attached, so it should be worded to be useful to the agent. When none is set, the field is an empty string. Metadata serves the user's own purposes, such as recording the end user that a store belongs to. Its keys are 1 to 64 characters long and its values are at most 512 characters. Lists can't be filtered by metadata.

Three of the four fields are tied to `updated_at`, the RFC 3339 time at which the store was last changed. Changing `name`, `description` or `metadata` updates that timestamp, and so does archiving the store. Changes to the memories inside the store leave it as it was.